Maintenance requests at a housing association are closed by an agent working in a web portal. The developer's code restarts its element counter at 1 on each page read, and now and then the agent presses a button it never meant to, with no error anywhere.

Element references in the browser use tool (`browser_toolset_20260801`) belong to the application. Its executor assigns tags such as `ref_2` and stores what each points to: an accessibility-node ID, a selector, or an equivalent. Renumbering references already handed out for a tab silently invalidates the ones Claude still holds, which explains the symptom.

The fix is one mapping per tab, with issued numbers left unchanged until that tab navigates. A reference applies only to the tab that produced it, and it is valid until the tab navigates or its DOM changes materially.